**A plugin scan is taking longer than expected**

Suppose you uploaded a plugin version through the Plugins API and its content scan has no result by your chosen deadline, for example 15 minutes. Sending identical files again is the wrong move here. Leave the version as it is and read its scan at a later time. If that deadline passes several times with no result, the next step is support. This guidance applies whenever the version's `content_scan` still reads `processing`.